A field marked `unvalidated` in output from Anthropic's experimental Claude for Healthcare plugin can mean that no connector was available for the code system the schema named. In the clinical-note-extract skill, extraction carries on in that case, and the completion report lists which systems had no connector. Validating such fields calls for the matching connector, for instance one for ICD-10, HCPCS or NPI Registry, or a terminology server covering SNOMED/RxNorm/LOINC.